**Q: How do I tell from Terraform whether an Anthropic telemetry destination is turned off, and who turned it off?**

Read the `state` attribute of the item in the `anthropic_beta_telemetry_destinations` data source of the Anthropic Terraform provider. It says whether the destination receives deliveries, and it has two nested attributes, `enabled` and `disabled`.

Under `disabled` is a read-only `reason`. It tells you whether a caller or the API disabled the destination and, when the API did, why. The nested attributes of `disabled.reason` are `caller`, `invalid_address`, `redirect` and `sustained_failure`.